`client.organization.workspaces` manages an organization's workspaces in the Anthropic Python SDK. `create(**params)` sends POST /v1/organizations/workspaces, `retrieve(workspace_id)` sends GET /v1/organizations/workspaces/{workspace_id}, and `update(workspace_id, **params)` sends POST to that per-workspace path. Each of the three returns a `Workspace`. `list(**params)` sends GET /v1/organizations/workspaces and returns `SyncPage[Workspace]`. The code uses `client` for the SDK client and `params` for keyword parameters.

```python
workspace = client.organization.workspaces.create(**params)
workspace = client.organization.workspaces.retrieve(workspace_id)
page = client.organization.workspaces.list()
```